**Union or variant: deciding whether a C# property changed type**

Whether a property is affected by the move from v12 to v13 of the Anthropic C# SDK, the first version on Claude API version `2026-10-21`, depends on the kind of class. On a single variant, such as `TextBlock`, `Type` is a `JsonElement` in both versions. On a union, which holds one of several variants, the property that tells them apart is no longer raw JSON. That covers `ContentBlock.Type`, `RawMessageStreamEvent.Type`, and the few `Name` or `Command` properties like `BetaMemoryTool20250818Command.Command`. Its new type is `ApiEnum<string, T>`, with `T` a per-union enum such as `ContentBlockType`.